**I'm sending four quarterly PDFs to separate Haiku calls. Once the results come back, how do I keep track of which number came from which quarter?**

The Claude Cookbook recipe "Using Haiku as a sub-agent" (published March 13, 2024) handles this with XML tags. In its sample run, each Claude Haiku 5.5 sub-agent call reads one of Apple's FY2023 earnings PDFs, and the extractions appear one after another, each wrapped in a tag whose attribute names the quarter:

```
<info quarter="Q2">…</info>
<info quarter="Q1">…</info>
```

Total net sales of $94,836 million sits inside the Q2 block and $117,154 million inside the Q1 block, so each figure stays tied to its PDF even though the reports use nearly identical headings.